**Deployment Guide (concepts/deployment.md) in the Zoom Team Chat skill**

The Deployment Guide, stored at concepts/deployment.md, is the document that the build-zoom-team-chat-app skill points to for production deployment of a Zoom Team Chat integration. The skill belongs to the partner-built Zoom plugin in Anthropic's knowledge-work-plugins repository. Three topics are named for the guide: Nginx reverse proxy setup, base path configuration and OAuth redirect URI setup. Local development is handled separately in the skill, using ngrok.